Kenji's IDE extension draws its history panel with a home-made script that opens every saved conversation file and reads it line by line. The panel was fine with ten conversations and now drags for heavy users.

He can replace the script with `list_sessions()` from the Claude Agent SDK for Python, available from `claude-agent-sdk` v0.1.51. It returns everything a session sidebar needs, and it scales because it looks at file stats and at slices from the head and tail of each transcript instead of parsing the whole file.

```python
from claude_agent_sdk import list_sessions

for s in list_sessions(directory=PROJECT_DIR):
    print(s.session_id[:8], s.custom_title or s.summary, s.git_branch, s.tag)

page_2 = list_sessions(directory=PROJECT_DIR, limit=20, offset=20)
```

Each entry also has `last_modified`, a timestamp in milliseconds. For long histories, `limit` and `offset` page through results, so the panel loads the first page and fetches more as the user scrolls.